**Which clicks reach my Claude Code mod?**

*I thought `ui.pointer` fired for any click in the Desktop app window, but clicks on messages do nothing and fast clicks get skipped.*

The event is narrower than that. Your mod receives `ui.pointer` when it has set the theme and the user clicks a part of the backdrop that the app doesn't cover, such as the empty space beside the conversation. The app forwards two clicks a second at most and drops any beyond that.

A typical handler updates state and requests a redraw:

```javascript
on('ui.pointer', async ($, e, next) => {
  warm = 1 - warm
  $.ui.invalidate('ui.render')
  return next(e)
})
```

Here `warm` is a number the mod passes to its `Shader` through `values`. `Shader` backdrops require Claude Code v2.1.326 or later in the Code tab.